**Go dev here. What's the import path for Anthropic's helpers that turn MCP objects into Claude API objects?**

They live in the `mcp` subpackage of the Anthropic Go SDK. Fetch it with:

```bash
go get github.com/anthropics/anthropic-sdk-go/v2/mcp
```

The subpackage builds on the MCP Go SDK, found at `github.com/modelcontextprotocol/go-sdk`. It holds the client-side MCP helpers, functions that convert between Model Context Protocol (MCP) types and Claude API types for programs that manage their own MCP client connection. Examples include `mcp.NewBetaTools(tools, session)` for tools and `mcp.ToMessage(message)` for prompt messages.